During outages, a platform team lead named Aiko splits the investigation among several engineers and then stitches their notes into one write-up. Her attempt to have a single agent do everything crammed every line of inquiry into one context.

Multi-agent coordination in Claude Managed Agents mirrors the way she already works. A coordinator agent receives the alert and delegates to specialist agents, for example three of them. Each specialist runs in its own context window, so the investigations stay separate, while all of them work on the same shared file system. The specialists report back, and the coordinator synthesizes their findings into a single result, such as an incident summary. Aiko reads one document rather than three sets of notes.